**Claude's vision capabilities**

Claude's vision capabilities let a developer place images inside the messages sent to Claude and ask questions about them. Claude can analyze an image, compare images, count the objects in a picture, or carry out other visual tasks. The Claude Academy course "Claude with Amazon Bedrock" teaches this feature under image support and describes its uses as running from document analysis to automated assessments. One such assessment is evaluating fire risk at a property from a satellite photo.